A supplier email must not leak competitors' names, details of other bids, a target price, unit prices, PO numbers or totals taken from purchase-order history, or rates held in `MFG_*` variables or the plant profile. To catch these, each draft is read on its own and rejected if any of them turns up. The quote-request package goes through the identical test. In Claude for Manufacturing it is called the outbound document check, described in `shared/secret-config.md` and used on every email by the `supplier-quote-request` skill.